**Decision guide: which recurrence value belongs on the NCR?**

The `ncr-writeup` skill in Anthropic's Claude for Manufacturing plugin has Claude check each new nonconformance report (NCR) against prior NCRs and closed CAPAs (corrective and preventive actions). Three questions settle which value Claude records.

**Is there any history to search?** If the plant has no quality document library, or the library holds nothing for this part, the value is `no_searchable_history` and Claude says "no searchable history available." The skill keeps this value separate from `first_occurrence` on purpose and forbids saying nothing. Citing the plugin's shared file `absent-is-not-zero.md`, it explains that silence reads as "no recurrence," a far stronger claim than the evidence supports.

**Did the search turn up a match?** When Claude searched and found nothing, the value is `first_occurrence`.

**For a match, did the earlier corrective action hold?** Claude must report this for any match, and the skill calls it the highest-value line in the whole chain.

| Finding | Value |
|---|---|
| It happened before, the fix worked, and this is something new | `recurrence_prior_capa_held` |
| It happened before and the fix did not hold | `recurrence_prior_capa_failed` |

The skill insists that `first_occurrence` and the two recurrence values must not be collapsed. It holds that a recurrence after a closed CAPA is materially more serious than a first occurrence, because it shows that the fix did not work, was never really implemented, or addressed a symptom. Such a finding changes what happens next and who needs to know, and in an audit it separates a minor observation from a systemic finding.